# Test plan for a hand-written Claude Enterprise Admin API client

A client that calls the user management endpoints under `https://api.anthropic.com/v1/organizations/` over raw HTTP has to do work that Anthropic's SDK would otherwise handle. These tests cover it.

**1. Headers.** Assert that every request carries `anthropic-version` and passes the Enterprise Admin API key in `x-api-key`. The SDK and the `ant` CLI add both automatically, with the key taken from `ANTHROPIC_API_KEY`, but a custom client must add them itself.

**2. Page size on member and invite lists.** Leaving out `limit` should be treated as 20. Reject values above 1,000 before sending.

**3. One ID parameter.** Fail any member or invite request built with both `before_id` and `after_id`. At most one is permitted.

**4. ID-based termination.** Feed the client responses containing `data`, `has_more`, `first_id` and `last_id`. It should page using those IDs and stop when `has_more` is `false`.

**5. Cursor-based termination.** Group and custom-role lists work differently. Their `next_page` value is opaque, so check that it is sent back as `page` with no parsing or alteration, and that the loop ends when `next_page` is `null`.

**6. `null` versus empty.** A group's `role_ids` field holds the IDs of its attached custom roles. Given `[]`, the client should record a group without roles. Given `null`, it should retry, because role data was temporarily unavailable. A deserializer that merges the two values fails this test.

**7. Two throttles.** Simulate 429 Too Many Requests on a list call and on an invite creation. The client should track them separately: most endpoints draw on one shared limit of 100 requests per minute per organization, while creating invites is capped at 1,200 requests per hour instead.